Hillclimbing is the practice of improving a Claude API application over repeated rounds, using an eval's score as the guide for which changes to keep. It depends on the eval (the scored set of test cases) being sound. Run over a broken eval, a hillclimb multiplies the misdirection already in the scores. The rounds "improve" an artifact of the eval instead of real performance, and the effort ends with nothing that can be shipped.